Rule R4 in the science reference of Anthropic's `k12-lesson-differentiation` skill, found in the GitHub repository anthropics/k12-teacher-skills, governs scaffolds for below-level students. Its stated goal is "to preserve productive struggle through sensemaking, not eliminate it." Under R4, a scaffold carries a student through the inquiry rather than around it, and Claude is told never to route below-level students away from the investigation when it adapts a science lesson into below, at and above tiers.